Seeing what each Claude effort level uses in tokens and seconds takes a program that holds the model, prompt and `max_tokens` fixed and varies one value. In Python, that value is the `effort` key of `output_config`, which sets how much Claude spends on a response. The resulting program is an effort sweep, shown for claude-opus-5-6 with the request text in `prompt`:

```python
client = anthropic.Anthropic()

for effort in ("low", "medium", "high", "xhigh", "max"):
    started = time.monotonic()
    response = client.messages.create(
        model="claude-opus-5-6",
        max_tokens=16000,
        output_config={"effort": effort},
        messages=[{"role": "user", "content": prompt}],
    )
    seconds = time.monotonic() - started
    details = response.usage.output_tokens_details
    thinking = details.thinking_tokens if details else 0
    output = response.usage.output_tokens
    print(f"{effort}: {output} output, {thinking} thinking, {seconds:.1f}s")
```